**Where can an agent declare a custom tool?**

Declaring your own tool on an agent, with `type` `"custom"`, requires a platform that offers custom tools through Managed Agents. Four do, on all models: Claude Platform on AWS, Claude Models on Google Cloud (Anthropic managed), Amazon Bedrock and the Claude API. Those four also offer custom tools through the Messages API. Three more platforms support custom tools on all models but list the Messages API alone, and they are Claude Models on Google Cloud (Google managed), Amazon Bedrock (bedrock-runtime) and Microsoft Foundry.